An unselectable card on the Data retention page in the Claude Console points to an organization-level setting: if **Anthropic managed** can't be chosen, the policy for new workspaces has to be changed first. Know the effects before you save. The workspace stops using Enterprise Frontier Safeguards (EFS, in beta), and Anthropic Human Review can come back on. Leaving EFS is also the result of choosing the **Legacy ZDR** (Legacy Zero Data Retention) card.